Manual shell commands in the Claude tab go unchecked in a Claude Desktop on third-party (3P) gateway deployment whenever server-side Auto mode checks are turned off. In that state, a built-in check still reviews the remaining risky actions. Anthropic's ending of the built-in check changes this: afterward, apps disregard the off value for those remaining actions. The boolean key that holds the on or off value is `inferenceGatewayAutoModeServerChecks` (since 4.16336.0, deprecated for Auto mode).